Tool functions are Python functions that Claude can call inside an application built with the Claude API, and they serve two purposes: giving Claude access to real-time information and letting it perform actions. A date/time tool shows the first purpose. When a user types "What time is it?", Claude would call the application's date/time tool, which supplies the current time for the reply.